# Decision Guide: Before Changing an `anthropic_beta_spend_limit`

Edits to a spend limit managed by the Anthropic Terraform provider have different consequences. The `anthropic_beta_spend_limit` resource caps metered spend for one scope and period, and these questions cover what each change does.

**Are you changing `scope` or `period`?** Neither can be updated in place. Terraform replaces the resource, deleting the old limit first and creating the new one afterward. Should the create fail, neither limit is in place until the next successful apply.

**Is the new `period` one your organization can use?** The `period` is the window that the limit resets over, and `amount` caps spend within each window. It accepts "daily", "monthly" or "weekly", but not every organization can use every value. A value that the API refuses makes the create fail after the old limit is already gone.

**Does a limit already exist for the target scope and period?** An organization has just one for each pair. Applying the resource takes that limit over and sets its `amount`, and destroying the resource deletes it.

**Are you changing only `betas`?** This list holds values sent in the `anthropic-beta` header on top of the provider's own `betas`, and editing it alone updates the resource in place. If the API stops accepting a value, correct the list and run `terraform apply -refresh=false`.

**Are you setting `amount` while `auto_raise` is not `null`?** That attribute shows an automatic raise, which Anthropic later reverts. Writing a different amount before the revert, through the API or in claude.ai, ends the raise for good: `auto_raise` becomes `null` and no revert happens, even if a later write restores the raised amount. Writing the same amount keeps the raise, and the limit still reverts. A later period's automatic approval can start a new raise on the same limit.